**Q: Autocomplete on `client.user_profiles` shows nothing about Bedrock. For EFS onboarding in Python, do I have to drop the Anthropic client to link a project to a profile?**

Keep the client. The Anthropic SDK has no method for the endpoint that links an Amazon Bedrock project to an end customer's user profile for Enterprise Frontier Safeguards (EFS), so you send a custom request with `client.post`, using an Organization Admin's credential. The beta header goes in `options`:

```python
import os
import anthropic

client = anthropic.Anthropic()

profile_id = "uprof_011CZkZCu8hGbp5mYRQgUmz9"

link = client.post(
    f"/v1/user_profiles/{profile_id}/providers/aws/bedrock_workspaces",
    cast_to=object,
    body={
        "workspace_arn": "arn:aws:bedrock:us-east-1:123456789012:project/proj_abc123def456",
        "application_token": os.environ["APPLICATION_TOKEN"],
    },
    options={
        "headers": {"anthropic-beta": "user-profiles-bedrock-workspaces-2026-10-21"},
    },
)

print(link)
```

Set `workspace_arn` to your project's ARN as AWS returned it. `APPLICATION_TOKEN` holds the project's application token from AWS.